A volunteer running a food-bank logistics helper keeps her Claude API key in a file and redirects it into a command. She also tries feeding the agent's definition in through the same channel, and the two collide.

The `ant` CLI for Claude Platform can take credentials on standard input: `--api-key-stdin` reads an API key, and `--auth-token-stdin` reads a bearer token. Each flag reads all of standard input, which leaves no room for a JSON or YAML request document there. The request body has to be passed with flags instead:

```bash
ant beta:agents create \
  --name "My Agent" \
  --model '{id: claude-opus-5-6}' \
  --api-key-stdin < key.txt
```

Agents are a beta resource. Scalar fields such as the name map directly to flags, and structured fields such as the model accept relaxed YAML-like syntax or strict JSON.